API key authentication through Claude Console or a supported cloud provider is the preferred way to reach Anthropic services from third-party software, tools or services. Open-source projects count as third-party tools here too. Linked billing is also a preferred route in apps that offer it: a customer links their own Claude Console organization to the app and pays Anthropic directly.